Getting software from an idea into production has traditionally meant passing work through a line of separate owners: product managers, technical architects, engineers, QA teams, release teams and operations. Each handover happens by way of documents, tickets and sign-offs. The phases these roles own usually number six, covering planning, design, building, testing, deploying and maintaining software. This whole process is the software development lifecycle, or SDLC, and the description comes from Anthropic's "The AI-native SDLC playbook" of August 21, 2026.